# From webhook to result: three event sequences

Three Claude Managed Agents quickstarts in Anthropic's claude-quickstarts repository create a session (a server-side run of an agent that Anthropic hosts) when an outside product sends an event.

**`slack/`, a stateless Bun webhook bridge with no database and no held connection**

1. Someone `@mentions` the agent in Slack.
2. The Slack event creates a session, with the channel and thread stored in session `metadata`.
3. The handler acks inside Slack's 3-second window.
4. The `session.status_idled` webhook reads the metadata back and posts a threaded reply.

**`linear/`, a stateless Bun bridge on Linear's Agent Platform**

1. The bridge installs through Linear OAuth with `actor=app`, and the first workspace to install owns it.
2. After an `@mention` or an assignment in an issue, the `AgentSessionEvent` creates a session whose `metadata` holds the Linear session and organization IDs.
3. The handler posts a "thought" inside Linear's 10-second window.
4. The `session.status_idled` webhook reads that metadata to post the reply as a comment. Stop in Linear interrupts the running session.

**`sentry-autofix/`, which turns a new Sentry issue into a pull request**

1. A signed Sentry webhook starts one session per issue.
2. Through the Sentry MCP server, which uses an `mcp_oauth` vault credential, the agent reads the stack trace and Seer's root cause analysis.
3. It reproduces the bug with a failing test in the mounted repository and pushes a branch.
4. The host opens the pull request through a custom tool, so the agent never chooses the repository, the base branch or the `Fixes` issue link.
5. Once the pull request is open, the host takes away the session's push access.